**What a gateway must pass for auto mode's server-side classifier review**

*Q: Our gateway permits `anthropic-beta` values by name. What do I need for the server-side classifier review in Claude Code's auto mode?*

Add the value that requests the review, currently `dangerous-tool-use-2026-09-03`, to your permitted list. That alone isn't enough, since the value is paired with a body field named `safeguards`, and both must reach the upstream unchanged. The return path matters equally. The review arrives in the `safeguard_results` field of the response, so hand responses and streaming events back to Claude Code exactly as received, with `safeguard_results` intact and tool-use IDs left as they are.